**A freight-quoting bot with too much plumbing**

A developer at a logistics startup built a bot that prepares shipping quotes with Claude. Most of the codebase has little to do with freight. It calls `client.messages.create()` in the Python SDK (`POST /v1/messages` over HTTP) again and again, runs whichever tools Claude asks for, and appends each result to the conversation before the next call.

Claude Managed Agents, currently in beta, is made for this case. It replaces a hand-written agent loop with managed infrastructure, and an agent built on the Messages API in this way can drop most of its loop code by migrating. The developer defines an agent once with `client.beta.agents.create()`, starts a session with `client.beta.sessions.create()`, and then exchanges events with that session. Only custom tools, such as the company's own rate lookup, still run in the developer's client.